# Lab plan: does a 256-dimension Voyage AI index retrieve the same result?

**Question.** A team is considering shorter embeddings (numeric vectors for text) from Voyage AI's `voyage-code-4` and wants to compare top results at 1024 and 256 dimensions on its own data.

**Background.** `voyage-code-4` produces Matryoshka embeddings, which hold coarse-to-fine representations in one vector. Shorter versions come from two routes: passing `output_dimension`, for instance `output_dimension=256`, when requesting new vectors, or keeping the leading dimensions of stored vectors and normalizing them again. This plan takes the second route, so one set of API calls serves both lengths.

**Procedure**, in Python with the `voyageai` package:

```python
import voyageai
import numpy as np


def embd_normalize(v: np.ndarray) -> np.ndarray:
    row_norms = np.linalg.norm(v, axis=1, keepdims=True)
    if np.any(row_norms == 0):
        raise ValueError("Cannot normalize rows with a norm of zero.")
    return v / row_norms


vo = voyageai.Client()
snippets = ["def add(a, b): return a + b", "def shout(s): return s.upper()"]
docs = vo.embed(snippets, model="voyage-code-4", input_type="document").embeddings
q = vo.embed(["sum two numbers"], model="voyage-code-4", input_type="query").embeddings

short_dim = 256
short_docs = embd_normalize(np.array(docs)[:, :short_dim]).tolist()
short_q = embd_normalize(np.array(q)[:, :short_dim]).tolist()

print(np.argmax(np.dot(docs, q[0])), np.argmax(np.dot(short_docs, short_q[0])))
```

**Helper.** `embd_normalize` divides every row by its Euclidean norm and stops with a `ValueError` when a norm is zero.

**Scoring.** `np.dot` stands in for cosine similarity. Voyage AI returns vectors of length 1, where the two measures are equivalent and the dot product is quicker. Renormalizing restores that length for the truncated vectors. Euclidean distance would rank the snippets identically.